Managing the change that AI brings takes several kinds of authority and knowledge, in Anthropic's view. Clearing organizational obstacles falls to the CEO or another C-suite sponsor. Functional leaders know the operational realities, and technology executives understand what implementation requires. Finance representatives follow ROI and manage the budgets, while legal or compliance leaders can set up governance frameworks. Anthropic's Enterprise AI Transformation Guide says successful change management starts by bringing these five roles together in an AI steering committee.